Already-cached turns get read from cache, not processed again, when a new instruction is added at the end of a Claude Messages API history and the bytes before it stay the same. That is the benefit of a mid-conversation system message, a `"role": "system"` entry appended to `messages` on supported models such as `claude-opus-5-6`. The benefit is not automatic. Unless the request includes `cache_control`, in automatic form or as an explicit breakpoint, no cache exists to read, and the whole conversation costs the regular input token price every time.